**Q: C# here, copying from a Go snippet. For a Claude Managed Agents agent, is it `MCPServers` or `McpServers`?**

Use `McpServers` in C#. `MCPServers` is the Go spelling of the same agent field, which lists the agent's MCP servers. Java and PHP write it `mcpServers`, and the base name is `mcp_servers`. Other fields should copy across from Go unchanged, since both the C# and Go SDKs for Claude Managed Agents (beta) capitalize `Name`, `Model`, `System`, `Tools`, `Skills` and `Multiagent`, as well as `Description` and `Metadata`. Should you ever borrow from Ruby code, the system prompt field there has a trailing underscore: `system_`.